**Q: Addepar and BlackRock connectors for Claude: what does each provide?**

Both belong to Claude for Financial Advisors, Anthropic's suite for advisors, in which connectors give Claude access to outside providers. The Addepar connector brings investment intelligence into Claude, giving advisors governed access to portfolio data, analytics and workflows across public and private markets. The BlackRock connector works through Advisor Center and brings in BlackRock's portfolio construction expertise, model portfolios and institutional analytics. Anthropic says the purpose of the BlackRock connector is to let advisors deliver holistic advice across public and private markets.